On Monday morning, none of a hotel group's internal tools answer in Claude. Over the weekend, an engineer onboarded a batch of newly acquired properties, each with its own booking server, which brought the list of exposed servers from 96 to 104. Even the original servers, untouched for months, are now unreachable.

The cause is a limit on MCP (Model Context Protocol) tunnels in Claude Enterprise. Each server is exposed through a route, a line that maps a name to an internal host and port. With more than 100 routes, the tunnel client can't connect, and none of its routes work. The failure covers the 96 older routes as well as the eight new ones.

The engineer trims the configuration to 100 routes or fewer and applies the change to the running tunnel stack. Counting routes becomes a step before each future onboarding.